Wording left over from an older Claude model does not collect only in prompts. Mandatory step-by-step procedures, phrases like "be maximally thorough," and rules that conflict are patterns that also tend to turn up in other text an application gives to Claude. Two further places worth checking against the model now in use are skills and tool descriptions.